**Q: I assume all the Fusion operations in rfq-to-quote were tested through the connector. True?**

No. The design-step reference for rfq-to-quote, in Anthropic's Claude for Manufacturing plugin, names two areas that have not been run.

Path B adapts a different part's model, and its open, save-as-new and untouched-check calls have not been run through the connector. Claude must say so at Gate 3, the pause where the estimator confirms or corrects the geometry estimate, when Path B ran.

Path C1 imports a STEP file when there is no drawing. STEP import through the connector is unverified, because it has never been run in the repo. Claude must say so on the line, every time.